An online shop's order assistant copies every reply from Claude back into the conversation by hand, with no condition. After a rare malformed reply, a refund tool fires that the developer expected to be skipped.

This is a known exception in the TypeScript and PHP SDKs' tool runner, the beta helper that executes Claude's tool calls and manages the loop. On models later than Claude 5.5, a response that doesn't match its schema can stop with `schema_enforcement_failed`, and the runner ordinarily doesn't run that turn's tool calls. It does run them if code adds the failed turn as the last message through `pushMessages()` or `setMessagesParams()`. The shop's loop should look at the stop reason before copying a reply and leave the failed turn out. A retry means starting a new runner without that turn.